A backend engineer from Sendai read English documentation comfortably but struggled to follow fast spoken English. He wondered how much of a Tokyo event about Claude he would understand, and whether he could ask his questions in Japanese.

At Code w/ Claude 2026 Tokyo, sessions ran primarily in English, and some were given in Japanese. The agenda marked those with "presented in Japanese", as it did for "The last mile is the spec" and "How to integrate Claude into your daily life". Live simultaneous interpretation, meaning spoken translation delivered while the speaker talks, was available in both directions throughout the event. He could therefore follow English talks in Japanese, and English-speaking attendees could follow the Japanese ones.

Office hours, the meetings that attendees signed up for in advance, were held in English. Knowing that, he wrote out his questions in English the night before.